**`$ARGUMENTS` in a Claude Code skill**

`$ARGUMENTS` is a placeholder used in a Claude Code skill's SKILL.md, the file that holds the skill's main instructions. It stands for all the arguments passed to the skill, delivered as a single string. The skills reference of the claude-code-setup plugin (anthropics/claude-plugins-official) gives this case: invoking `/deploy staging` makes `$ARGUMENTS` equal "staging". Example skills in that reference use it in lines such as:

```yaml
Create component: $ARGUMENTS
```